**Q: I've been reviewing the Fax.Plus plugin for Claude, and my impression is that the outbox has its own tools, apart from the general fax ones. Is that so?**

That impression is correct. The Fax.Plus plugin, which brings cloud-based fax to Claude, lists four outbox tools in the Claude marketplace:

- `list-outbox-faxes`
- `get-outbox-fax`
- `delete-outbox-fax`
- `bulk-update-outbox-faxes`

Each of the four names mirrors a general fax tool with `outbox` inserted: `list-faxes`, `get-fax`, `delete-fax` and `bulk-update-faxes`. The match by name is partial, however. Fax.Plus also lists `get-fax-report` and `get-fax-thumbnail`, and no tool with `outbox` in its name corresponds to either of those.